**`API Error: 400 you aren't in a group that can use this gateway` in Claude apps gateway**

`API Error: 400 you aren't in a group that can use this gateway. Ask your administrator to add you to one` means every upstream of Claude apps gateway has a `groups` list and the developer's session carries none of the listed groups. Add the developer to a listed group in your identity provider (IdP), or list an upstream with no `groups` last to serve everyone else. The gateway reads groups again at the developer's next token refresh. If the IdP omitted groups and its userinfo endpoint returns them, set `oidc.userinfo_fallback: true`.